Troubleshooting an interactive connector, a connector that shows a live app in Claude, depends on the symptom. If the interface isn't appearing, check that the connector is connected and enabled for the current conversation, then try a new conversation with a question the connector handles. If the connector isn't responding to interactions, check the internet connection, and refresh the page or restart Claude Desktop. Should the problem persist, disconnect the connector and reconnect it.